**A callback address that points inside the network**

Sana's Model Context Protocol (MCP) server posts notifications to URLs that clients supply. She checks each hostname once, at registration. A tester then shows her a domain that resolves publicly at first and to an internal host later.

That is DNS rebinding, a route to SSRF, in which the server is coerced into requesting internal hosts. For webhook mode (`events/subscribe`), the MCP Events Extension (SEP-3415, created 2026-10-05, status Final) addresses it with these measures:

1. Validate the IP at delivery time against the IANA special-purpose registries.
2. Connect to that validated IP, keeping the original Host and SNI.
3. Follow no redirects.

A callback-URL allowlist is an optional addition. Sana moves her check from registration to delivery time. Poll and push modes make no outbound requests to client-supplied URLs, so this threat is specific to webhooks.